**Managed Agents coordinator: how do I limit delegation to the agents I listed and nothing else?**

Disable inline agents in both halves of the `multiagent_20261001` config. The `subagents` block (agents the coordinator spawns in their own threads) and the `workflows` block (agents used in workflow runs) each carry an `inline_agents` setting. With `{"type": "disabled"}` in both, the coordinator delegates only to the agents in `predefined_agents`, with no inline agents.

In the Python SDK, this goes on the beta call `client.beta.agents.create`, where `reviewer` and `test_writer` are agents created earlier:

```python
multiagent={"type": "multiagent_20261001",
            "subagents": {"type": "enabled",
                          "predefined_agents": [reviewer.id, test_writer.id, {"type": "self"}],
                          "inline_agents": {"type": "disabled"}},
            "workflows": {"type": "enabled",
                          "predefined_agents": [reviewer.id],
                          "inline_agents": {"type": "disabled"}}},
```